Setting a Jira Cloud sprint to active or closed is done through its `state` field, which takes `active` or `closed` in the body of `PUT /rest/agile/1.0/sprint/{id}`. The same update can also carry `name`, `startDate`, `endDate` and `goal`. Making a new sprint is a different call that includes `originBoardId` alongside `name`, `startDate`, `endDate` and `goal`, and it is sent to `POST /rest/agile/1.0/sprint`. The jira-api skill in Anthropic's claude-tag-plugins repository gives both body shapes.

```
PUT /rest/agile/1.0/sprint/{id}
{"state":"active"|"closed","name","startDate","endDate","goal"}
```